**Project log: taking a Linked billing app from creation to Active**

Linked billing, a beta feature of the Claude API, lets a customer link their organization to an app so that Anthropic charges that organization for the requests the app bills to it. These fictional entries come from Mei, who is launching a translation tool.

**Entry 1.** I confirmed the two prerequisites: I hold the Admin role in our organization, and the app is already set up for Linked billing. The OAuth apps page of the Claude Console lists it as **Testing**, the status of an app that hasn't been published.

**Entry 2.** I tried to loosen **Who can link**. It reads **Test users only** and stays locked until the app is live, so for now only people I name can link an organization.

**Entry 3.** Naming them was quick. From https://platform.claude.com/customers/oauth-apps I opened the app, chose the **Settings** tab, and found **Test users** under **Who can link**. I typed each address, clicked **Add** after each one, and clicked **Save changes** at the end.

**Entry 4.** Reaching customers takes a proven domain and a published app, followed by Anthropic's review. Organizations that Anthropic invoices for their API usage skip the review. We aren't invoiced, so we go through it.

**Entry 5.** I proved the domain and published. The status is now **In review**, which the Console also shows when Anthropic is reviewing a change to an app. A rejection of the app or of a change would appear as **Not approved**.

**Entry 6.** The status reads **Active**. The app is live, and any eligible customer can link to it without being on my list.